**Why did my external key's provider settings lock after a workspace attached?**

*Seems arbitrary that I can't point the config at a different KMS key any more. What's the reasoning?*

The lock exists because of decryption. A Claude API external key config is an organization-scoped CMEK configuration that workspaces attach to, and existing encrypted data needs that config in order to be decrypted. For that reason, the provider fields become effectively immutable as soon as any workspace references the config. In practice, the Update External Key endpoint (`POST /v1/organizations/external_keys/{external_key_id}`) no longer lets you change `provider_config` or `geo` from that point, while `display_name` stays editable.